A wedding-planning startup uses Claude to draft vendor emails. Nobody has ever built a scored test for the drafts; quality is whatever customers don't complain about. When the monthly bill climbs, the founder proposes the most obvious fix, which is to swap in a different model tonight.

Without an eval, meaning a test that measures quality, a model swap is the riskiest cost-saving change for a Claude app, and it belongs last. The no-eval cost checklist runs in this order:

1. Caching
2. Input trimming
3. Agent-loop hygiene
4. Output
5. Batch
6. Effort
7. Model

The startup should begin with caching and work down, reaching the model only after the other six. The order is different for apps that do have an eval: they can detect which combination of model and effort is cheaper, so their search explores model and effort early.